Quick workflows in Claude Code can take the form of commands such as `/test`, `/pr-review` and `/explain`. These three serve as the examples for the Slash Commands category, one of five kinds of automation that Claude can recommend after analyzing a project. The plugin behind those recommendations is Claude Code Setup, which Anthropic maintains in the anthropics/claude-plugins-official repository on GitHub.